An office manager at a dental practice has just been given access to Claude and has no idea where to begin. She wants to use it for her daily work and would like something more orderly than trial and error.

Claude 101, a course on Claude Academy, fits her goal because it teaches how to use Claude for everyday work. It opens with what Claude is and how to have an effective first conversation, then moves on to effective prompting. Later lessons cover projects and skills, which give Claude reusable context, and artifacts, which are for creating and sharing work. The course also covers connected tools. She can take it at academy.claude.com/courses/claude-101 with a Claude account on any plan, although a few of the features it covers need a paid plan to try hands-on.